Lucía, a freelance translator and amateur cyclist, finished an interval ride and suspects she faded in the last few efforts. The summary screen shows only an average. She wants to see each effort separately and learn whether anything in the ride was a personal best.

The athletedata plugin gives Claude access to that depth. Its Claude marketplace listing says it covers "every workout in detail", and spells out what that means: laps, heart rate, power and pace, zones, personal records, FTP (functional threshold power), VO2max and power or pace curves. Laps combined with power and heart rate are what Lucía needs to compare her first interval with her last. She can ask Claude, in ordinary words, to go through the ride lap by lap, report the zones she was in, and check her power curve and personal records.